**Q: Why wouldn't Base44 let pre-Fable 5 Claude models touch its core platform?**

Yoav Orlev, Base44's Head of Product, traced the problem to how those models chose their next step. In Anthropic's July 2026 customer story he said: "The decision on what to do next is a crucial one and most of the time [earlier] models would take, I would say, a naive approach."

Error handling was the example given. When a Claude model earlier than Claude Fable 5 got stuck on an error, it would keep working the spot in front of it. It would not recognize that the fix probably already existed elsewhere in the code and go searching for it. Orlev suggested that such models couldn't be trusted with core work like Base44's system prompt or its native mobile infrastructure.